For the Messages API, which provides direct prompting access to Claude models, the HIPAA status is a single word: "Eligible". This means that the API is eligible for HIPAA readiness, and no further details accompany the entry. The zero data retention (ZDR) status of the same API differs in form, because it carries a note that restrictions apply to Covered Models. Both statuses apply to `/v1/messages`.